**Troubleshooting: The Daloopa Connector Is Not Accessible in Claude for Financial Services**

**Symptom.** An analyst wants fundamentals and KPIs (key performance indicators) from SEC filings, which is the high-quality data that the Daloopa connector supplies, but the team cannot access the connector.

**Background.** Daloopa is one of the financial data providers that Claude for Financial Services reaches through Model Context Protocol (MCP) connectors. Access has two requirements, and both must be met.

**Check 1: Does the organization have Claude for Financial Services?** The product is the first requirement for the financial data provider connectors. A Daloopa license alone does not satisfy it.

**Check 2: Does the organization hold a valid license for the provider?** The second requirement is a valid license to connect to each preferred data provider. Having Claude for Financial Services does not replace a Daloopa license.

**Check 3: Has the MCP server been configured?** If both requirements are in place, look at setup. Claude for Financial Services includes technical setup assistance for MCP server configuration, so ask for that help.

**Related support.** Three other kinds of support are also included with the product:

- Ongoing support covers integration management and optimization, which suits an integration that needs attention after initial setup.
- Best practices guidance addresses financial analysis workflows, for teams that are connected but unsure how to structure their work.
- The six-week implementation program provides FSI-specific training, designed for financial professionals.

The same checks apply when another provider's connector is inaccessible: confirm the product, confirm that provider's license, then review the configuration.